Searching by organization ID won't find an organization to invite into a Claude parent organization (the entity storing shared single sign-on settings), because only names are matched and just a limited set of results is displayed at once. If a distinctive piece of the name also turns up nothing, two causes remain: a member whose email address isn't on one of the parent's verified domains, or existing membership in a different parent organization. These checks apply to the invite list that Team and Enterprise organizations use under Merge Organizations on claude.ai.